**Aren't `max_tokens` and `task_budget` two names for the same limit? Having both in a Claude API request feels redundant.**

They differ in what they cover and in whether they're enforced. `max_tokens` applies to a single request and is hard: generation stops when it's reached. `task_budget`, a Messages API beta enabled by the `task-budgets-2026-03-13` header on supported models such as Claude Opus 5.6, covers an entire agentic loop, which can stretch over many requests. It is advisory: a target for pacing that the API doesn't enforce.

Since one measures a request and the other measures a loop, the two values are independent. The API accepts a task budget larger than `max_tokens` and also accepts one that is smaller, with no required ordering between them.